Microsoft Foundry is one of the platforms where structured outputs have stable status. The same holds for Claude Models on Google Cloud, and it holds for both offerings there: Anthropic managed and Google managed. Structured outputs are the Claude feature that makes a supported model's response follow a JSON schema supplied with the request, which is useful when the answer has to take the format of an API response.